**What type does `System` accept?**

*Claude C# SDK. System prompt in two parts. What do I assign?*

The `System` property is typed `MessageCreateParamsSystem?`, a union that holds either a `string` or a `List<TextBlockParam>`. A two-part prompt uses the list form, with one `TextBlockParam` per part:

```csharp
System = new List<TextBlockParam> {
    new() { Text = "You answer questions about train timetables." },
    new() { Text = "Reply in two sentences or fewer." },
},
```

Two traps come up here. No `SystemTextBlockParam` type exists, so the elements are plain `TextBlockParam` objects. Also, the implicit conversion into the union works only from the concrete `List<TextBlockParam>` type. An array literal holding the same blocks will not convert, so write out `new List<TextBlockParam>`.